**I assumed a Claude Approvals rule kicks in whenever the file is in its `paths`. Mine isn't doing anything. What am I missing?**

A path hit is only the first step. Claude Approvals separates a rule that matches a file from a rule that applies to it.

A rule in `.claude/approvals.yml` matches a changed file when its `paths` list includes that file and no `"!"` item in the list takes it back out. To apply, the rule needs three things: it matches, its `mode` is `enforce`, and its `if` condition is either true or absent.

So check those in order. Look for a `"!"` exclusion that removes the file, confirm that the mode is `enforce` rather than `observe`, and see whether the `if` condition is false for this pull request.